**Design note: two ways to run Claude Code through AWS**

*Context.* Our engineering group works in AWS and wants Claude Code usage paid for there. Two deployment options qualify, Amazon Bedrock and Claude Platform on AWS, and their names make them easy to confuse.

*What they have in common.* Both are available in multiple AWS regions. Both let Claude Code authenticate with either an API key or AWS credentials. Spending on either one is tracked in AWS Cost Explorer, and both offer IAM (identity and access management) policies and CloudTrail as their enterprise features.

*Where they differ.* Amazon Bedrock is the fit for AWS-native deployments, and its pay-as-you-go charges are billed through AWS. Claude Platform on AWS is the fit for an organization that wants AWS Marketplace billing together with Claude API features, and its pay-as-you-go charges are billed through AWS Marketplace.

*Setup.* For Amazon Bedrock, a developer can use an interactive wizard. Start Claude Code:

```
claude
```

At the login prompt, select **3rd-party platform** to launch the wizard. That wizard is offered for Amazon Bedrock and Google Vertex AI. Claude Platform on AWS has its own setup instructions.

*Decision rule.* Pick Amazon Bedrock when the goal is an AWS-native deployment. Pick Claude Platform on AWS when the goal is AWS Marketplace billing with Claude API features. Regions, credential types, cost tracking and enterprise features are described the same way for both, so those items do not settle the choice.